`session.Tools(ctx, nil)` yields the tools of a connected MCP server one at a time, each with an error to check. In the Claude API's Go SDK, every yielded tool goes through `mcp.NewBetaTool` and into a slice for the beta tool runner. Here `session` is the open MCP session, `client` the Anthropic client, and `params` the `BetaMessageNewParams` for the request:

```go
var tools []anthropic.BetaTool
for mcpTool, err := range session.Tools(ctx, nil) {
    if err != nil { log.Fatal(err) }
    tool, err := mcp.NewBetaTool(mcpTool, session)
    if err != nil { log.Fatal(err) }
    tools = append(tools, tool)
}
runner := client.Beta.Messages.NewToolRunner(tools, anthropic.BetaToolRunnerParams{BetaMessageNewParams: params, MaxIterations: 5})
```